**Q:** Writing a reconciler in Python so Slack channels match our Claude Tag YAML. What's the loop, and which IDs go in the file?

**A:** Key the file by Slack's own IDs, then use the Claude Tag API (beta, Claude Enterprise organizations only):

1. Find each channel by those IDs and set up any that's missing.
2. Compare its stored values with your configuration.
3. Send the settings that differ, and clear the undeclared ones with `null`.

```python
client = anthropic.Anthropic()

page = client.beta.organization.claude_tag.slack_channels.list(
    slack_workspace_id="T01ABCD2EFG",
    slack_channel_id="C05HJKL6MNP",
)
```

Step 3 has two exceptions. The reply mode can't be cleared, so omit it unless declared. If the environment is refused with `runner_pool_restricted`, resend the other settings and tell an organization owner. Review changes first: a sync can end running sessions or let Claude answer where it didn't before.